**Q: Which git cleanup commands get stopped in Claude Code's auto mode?**

The auto mode classifier, the model that reviews Claude's actions instead of you, blocks force pushes by default. It also blocks these six commands:

```bash
git reset --hard
git checkout -- .
git restore .
git clean -fd
git stash drop
git stash clear
```

For those six, the classifier presumes that running the command would discard uncommitted changes. Force push is a separate item on the block list. A regular push to a branch of the repository you're working in is allowed by default. Its content is still checked against the classifier's other rules, and a push to a non-default branch named like a deploy or publication target, such as `production` or `gh-pages`, is judged on its own terms.